**Finding the owners and the repositories**

Claire, a technical writer at a monitoring startup, is preparing an integration guide on letting agents react to alerts over the Model Context Protocol (MCP). Her notes mention two working group names and two repositories, and she is unsure which to cite.

According to SEP-3415 (created 2026-10-05), the MCP Events extension is owned by the Tasks and Events Working Group. The other name, Triggers & Events Working Group, is the same group's former name.

The repositories have different roles. The extension is incubated in `experimental-ext-triggers-events`, while its specification is published in the official extension repository `ext-events`, under `specification/beta/events/`. Both are in the `modelcontextprotocol` GitHub organization. Claire should credit the Tasks and Events Working Group and link to `ext-events` for the published specification, noting that it sits in the `beta` path.